**Text that reaches your backend even with prompts excluded**

Tool names, tool descriptions, agent names, MCP (Model Context Protocol) server names, and any `conversation_id` you assign all appear in your observability backend when the Anthropic Python SDK traces Claude requests with OpenTelemetry, even though prompts and responses are left out. That is the behavior of the default content mode, visible in `client.open_telemetry` under `traces` as `'content_mode': 'metadata_only'`. Because the conversation ID is exported in this mode, it should hold no user data. The tracing feature is in beta, so span names and attributes may change between versions.